A security engineer worries that one AI review of a pull request could miss a flaw. Down the hall, a community manager finds that her content filter either blocks too much or lets too much through. Anthropic's "Building Effective AI Agents" guide offers both of them voting, an approach to parallelization in which several prompts examine the same material. The guide says voting patterns work well for reviewing code for vulnerabilities with several different prompts, which suits the engineer. It also says they work well for evaluating content appropriateness with multiple prompts, using different vote thresholds to balance false positives and false negatives. A vote threshold is the number of prompts that must flag an item before it counts as flagged, and it is the setting the community manager would adjust.